A consultant is writing a briefing for a client's board on why so many company AI experiments impress in a demo and then never go live. She wants concrete causes she can cite.

Anthropic's case study on Workato, an integration company that uses Claude, names three obstacles between proof-of-concept and production. First, connecting several application-specific integrations overwhelms the context window, the amount of material a model can take in at once. Second, open source connectors don't meet security requirements. Third, there is no clear way to give users access to corporate data without exposing credentials or creating compliance risks. The case study sets these against what teams are trying to do: connect Claude to Salesforce for customer data, ServiceNow for IT tickets and Workday for employee information. In its account, enterprise AI projects often stall before they deliver value.